Each night, a public library has an agent check its catalog for broken links and duplicate records. The librarian who maintains it wants every nightly run capped, but also wants to drop the cap during the annual inventory week and bring it back afterwards.

Scheduled deployments in Claude Managed Agents fit this. A scheduled deployment fires sessions, and it can carry a budget that is copied onto each session it fires. Every nightly session then has its own ceiling on list cost (usage priced at public list rates, with amounts in cents, so `"500"` is $5) and pauses with `stop_reason: budget_reached` at the cap.

The update rules differ between the two levels. A deployment's budget is clearable and re-addable, so the librarian can clear it for inventory week and add it again later. A budget on an individual session is create-only, and once removed it can never be re-added.